**The contractor who vanished from the graph**

After merging duplicate names, an incident analyst searches his graph for a contractor he knows was extracted. The node is gone, and nothing raised an error.

The Claude Cookbook knowledge graph guide warns about this failure in Claude-driven entity resolution. Claude groups raw names into clusters, and those clusters fill `alias_to_canonical`, a dict from each raw name to its canonical name. A name that Claude leaves out of every cluster has no entry, so it silently disappears when the graph is built.

A production resolver should fall back to a single-element cluster for unmatched names. In Python, where `Cluster` is a Pydantic model with `canonical` and `aliases` fields, `clusters` is Claude's result and `entities_of_type` is the input:

```python
matched = {a for c in clusters for a in c.aliases}
for n in {x["name"] for x in entities_of_type} - matched:
    clusters.append(Cluster(canonical=n, aliases=[n]))
```